VinSolutions CRM, a Cox Automotive customer relationship management product, uses Claude to generate personalized emails and texts from dealers to consumers. The messages are based on real consumer shopping interests. To keep them accurate, the system verifies vehicle information against Cox Automotive's proprietary database. Anthropic's case study says that the resulting dealer-consumer interactions are more engaging and lead to appointments and sales.